**Q: I got `Budget limit reached` in a `claude -p` run that uses subagents. What happened, and if I resume, does the earlier spend count against my cap again?**

The run's spend reached the cap set with `--max-budget-usd`, Claude Code's print-mode spending limit. From that point, spawning another subagent fails with `Budget limit reached`, and Claude Code stops any background subagents that are still running. These enforcement behaviors require Claude Code v2.1.217 or later.

The earlier spend won't count again. When you return to the conversation with `--continue` or `--resume`, totals restored from earlier runs are excluded from the cap. The cap relies on a client-side estimate and spend can pass it, so leave headroom.